A direct message (DM) session in Claude Tag can take on a repository from a registered GitHub Enterprise Server host only when two conditions are both true. First, the sender's GitHub Enterprise account has push access to the repository. Second, your organization's GitHub App installation on the instance includes that repository. Meeting just one of them isn't enough for Claude to add it.